**Q: I'm building URLs by hand for beta Managed Agents. Sessions stream at `/events/stream`, so a thread streams at `/threads/{thread_id}/events/stream`, correct?**

That path is wrong, because the two stream endpoints don't follow the same pattern. The thread event stream leaves out the `/events` segment, while the session event stream keeps it:

```
Session: GET /v1/sessions/{session_id}/events/stream
Thread:  GET /v1/sessions/{session_id}/threads/{thread_id}/stream
```

The thread's event list does include the segment: it is GET `/v1/sessions/{session_id}/threads/{thread_id}/events`. In the Anthropic TypeScript SDK, `client.beta.sessions.events.stream(sessionID, { ...params })` calls the session stream endpoint, and `client.beta.sessions.threads.events.stream(threadID, { ...params })` calls the thread stream endpoint, even though that method's name contains `events`.